A backend engineer moving into chat apps has built both halves of a Zoom bot and written its commands. He is unsure where the startup calls go and which half to launch first.

The Zoom Rivet multi-client example in the Zoom plugin's rivet-sdk skill, from Anthropic's knowledge-work-plugins repository, shows one order. After the imports and port constants, the rest runs inside an async function. It constructs `chatbotClient` (a `ChatbotClient`, for commands) and `teamchatClient` (a `TeamChatClient`, for Team Chat API lookups), registers the slash-command handlers, and starts both clients last:

```javascript
(async () => {
  // construct chatbotClient and teamchatClient
  // register the "help" and "channels" handlers

  await teamchatClient.start();
  await chatbotClient.start();
})();
```

`await teamchatClient.start()` comes first and `await chatbotClient.start()` second. Because each call is awaited, the chatbot client's start begins only after the Team Chat client's `start()` has resolved.